When a computed figure from Claude looks surprising, a developer will want to read the exact commands behind it. The Messages API response for the code execution tool keeps them: commands alternate with their tool result blocks, and Claude's written text follows. With the Anthropic Python SDK, one line dumps everything in `response`, the object returned by `client.messages.create(...)`:

```python
print(response.to_json())
```

The blocks that contain the commands have the type `server_tool_use`.